# From private draft to shared Claude Code plugin

A Claude Code plugin is a directory of components such as skills, agents, hooks, and MCP servers that loads as one unit. It passes through two stages, and only one option in the second stage requires you to run a marketplace.

## Stage one: development

While you write the plugin, Claude Code can load it with no marketplace at all. Three tools serve this stage:

- `--plugin-dir` loads a local directory or `.zip` archive, and the plugin lasts one session.
- `--plugin-url` fetches a `.zip` archive from a URL, also for one session.
- `claude plugin init` writes a starter plugin under `~/.claude/skills/` that loads across sessions, unless an administrator has blocked skills-directory plugins.

```bash
claude plugin init my-tool
```

## Stage two: sharing

A plugin you built locally lives only on your own machine until you share it. When it is ready for others, you have three options. You can send it directly to a few people, list it in your own marketplace, or submit it to Anthropic's directory.

The directory differs from the other two options in having a review. A submitted plugin has to pass before anyone can add it from there. After that, people add it on claude.ai and in Cowork, and their account carries it to Claude Code. An author whose audience works in those products should know that the same folder installs there with a different subset of components.